Fifteen minutes is the time that Anthropic gives for putting a set of Claude Enterprise cost controls in place. Within that estimate fall model defaults and entitlements, a view of spend for each teammate, and Analytics Chat, which answers cost questions in plain English. The figure comes from the learning outcomes that Anthropic lists for its on-demand webinar "Scaling Claude with Cost Controls."